`toolAliases` is a TypeScript Agent SDK option of type `Record<string, string>`, `undefined` by default. Each key is the name of a built-in tool and each value is the name of an MCP (Model Context Protocol) tool. With a mapping in place, Claude calls your MCP implementation in place of the built-in tool. The entry below points `Bash` at the MCP tool `mcp__workspace__bash`.

```typescript
const options = {
  toolAliases: { Bash: "mcp__workspace__bash" },
};
```